A fingerprint, in Claude API cache diagnostics, is what the API stores about a request so the next one can be compared with it. Its contents are limited to hashes and token-count estimates, and raw prompt content is never included. Fingerprints are kept for a limited time, are scoped to your organization and workspace, and serve no purpose other than this comparison.